The `/claude-api build-eval` workflow offers three options when production inputs for a Claude app eval contain personally identifiable information (PII) that cannot sit in a repo or face forced deletion under a retention policy. The repo can store only identifiers, with the runner fetching real inputs at eval time so nothing sensitive lands on disk. The app's owner can pull and anonymize a sample. Each real input can also be rewritten into a synthetic one that keeps shape and difficulty but replaces identifying content, shown to the owner before use.